**Editing a Claude Code plan by hand**

Sometimes a plan that Claude proposes in Claude Code is nearly right, and rewriting a step yourself is simpler than describing the fix. Plan mode lets you edit the plan text directly before Claude goes ahead. The plan opens in whichever text editor is your default. The shortcut for this is `Ctrl+G`, pressed once Claude has presented the plan and is asking how to proceed.